**Grouping Claude Academy enrollments by course**

A count of learners per Claude Academy course equals the count of that course's enrollments, since no member holds more than one in the same course. Group the Admin API's `academy_enrollment` objects by the course's ID, because the readable name can be missing: it is `null` for a course that isn't offered to your organization. When present, the name is in English, for example `Claude Code 101`. The ID is in `course_id` and the name in `course_title`.